**`client.files.download` for Agent Skills output**

`client.files.download(file_id)` is the Files API method that retrieves files produced by Agent Skills on the Claude Messages API. A skill writes its output, such as a `.pptx` or `.xlsx` file, inside the execution container, and the response carries a file ID for each one. Pass that ID to the method, here in Python:

```python
client.files.download(file_id)
```

The HTTP equivalent is `GET /v1/files/{id}/content`.